A build engineer named Eduardo has a Claude Code hook that calls a tool on an MCP server before certain actions run. He wants the action stopped whenever that call itself breaks, so that a dead server never lets work slip through unchecked.

Claude Code 2.1.328 gives him that option. Hooks of the `mcp_tool` kind can now carry the same failure setting that command hooks and HTTP hooks already had:

```json
"onFailure": "block"
```

With it in place, a hook whose call fails blocks the action it was guarding. Eduardo adds the line to his `mcp_tool` hook, and from version 2.1.328 a failed call to his MCP server ends in a block.